**`plot_performance` in the RAG cookbook**

`plot_performance` is a Python helper in the July 2024 Claude Cookbook guide on Retrieval Augmented Generation (RAG). The notebook calls it after the final evaluation to put all three pipelines in one chart. The call passes the path `"evaluation/json_results"`, a list of the pipeline names and a `colors` list with three entries.

```python
plot_performance(
    "evaluation/json_results",
    ["Basic RAG", "Summary Indexing", "Summary Indexing + Re-Ranking"],
    colors=["skyblue", "lightgreen", "salmon"],
)
```